Automation and decisions that are grounded in real customer context depend on Claude being able to reach the customer data itself. One Claude marketplace listing offers this for people who keep their customer records in a particular AI-Native CRM: adding its Connector gives Claude direct access to their richly-structured customer data. The listing presents intelligent automation and context-grounded decision-making as the benefit, and the product is the Day AI Connector.